An organization's Inference hooks endpoint can keep receiving prompts, along with files or their details, while none of its verdicts stop a request or an upload. This way of running is called shadow mode. Whether it is on following a configuration change appears in the `shadow_mode` field of `inference_hooks_config_updated` activities in the Claude Compliance API feed (`GET /v1/compliance/activities`). Null in that field shows only that the update left the mode untouched, not that it is off.